The VS Code chat panel for Claude Code gained a new sign-in path in version 2.1.316, released on October 31, 2026. A developer can sign in to a Claude apps gateway directly from the chat panel. No terminal is needed to complete that gateway sign-in.